**Manual test run of a status line program on macOS and Linux**

These commands run a status line program for Claude Desktop on third-party (3P) by hand on macOS or Linux, using the app's working directory and `PATH`. The program normally prints organization text above the message box, and its entries in `main.log` omit its output. Running the commands in a new terminal window shows the program's own error messages, followed by its exit code. The path `/opt/example/bin/status-line` is a sample.

```bash
cd /
echo '{"session_id":"test","cost":{"total_cost_usd":1.24}}' | env -i HOME="$HOME" PATH=/usr/bin:/bin:/usr/sbin:/sbin /opt/example/bin/status-line
echo "exit code: $?"
```